**Our crypto library does P-256 but has no ML-DSA. Are we stuck when verifying Access Transparency checkpoints?**

No. A verifier for the transparency log (beta, Compliance API) skips any entry in `log_keys`, the array from `GET /v1/compliance/transparency_log/keys`, whose `algorithm` it does not support. Use the `ecdsa_p256_sha256` key: its signature is ECDSA P-256 in ASN.1 DER encoding, computed over the SHA-256 of the note body, meaning the checkpoint bytes before the blank line, trailing newline included. The other type, `ml_dsa_65`, is an ML-DSA-65 signature as defined in FIPS 204, made over the note body with an empty context string. Checkpoints served from February 5, 2027 carry both signatures, so accept several signature lines and skip the unsupported key before parsing its `verifier_key`.